Raw search content is extra baggage for an agentic workflow that never reads it. The Claude API can drop the nested pairs of `server_tool_use` and result blocks, provided a code execution call finished in that same response and consumed them. Direct-call results and results from a paused code execution call stay complete, because the next request needs to send them back. To opt in, change `response_inclusion` from its `"full"` default on `web_search_20260318` or a later web search version.

```json
{"type": "web_search_20260318", "name": "web_search", "response_inclusion": "excluded"}
```